**Who uses Twelve Data?**

According to its own listing in the Claude marketplace, Twelve Data "is used by thousands of developers, quant researchers, and financial professionals worldwide." Quant researchers are people who study markets with quantitative methods. The claim is the listing's, and it gives the scale only as "thousands," with no exact count. Twelve Data appears in the marketplace as a connector that gives Claude access to global financial market data, including prices, technical indicators and fundamentals for stocks, forex, crypto and ETFs.